**Q: I'd like to automate our whole Claude Tag setup, from hooking up Slack to cleaning out old Bundles. Is there anything the API can't do?**

Yes. The Claude Tag API (beta, Claude Enterprise only) manages Claude Tag in Slack, but several tasks remain in claude.ai. They include:

* Connecting or disconnecting a Slack workspace or Enterprise Grid
* Editing your organization's Slack defaults, found on the **Slack** page in Claude Tag settings
* Deleting a Claude Tag Bundle
* Managing Claude Tag spend limits
* Changing any Claude Tag setting outside the six that the API covers

Both ends of your plan are on that list, so the Slack connection and the Bundle deletions need to be done in claude.ai. The list isn't exhaustive.